**Halting an agent so that its tools can be edited**

Tools and MCP servers can't be edited while a Claude Managed Agents session (beta) is `running`; the session first has to become `idle`. Halting it carries a possible loss: if async tools are in use and the agent is doing nothing but waiting on them, that awaited work is ended. Halting also leaves any open workflow run in place, and such a run still makes the edit fail. The event that brings a running session to `idle` is `user.interrupt`, and it should be sent by itself.